Remote sessions in the Compliance API, returned to Claude Enterprise organizations at `/v1/compliance/apps/sessions/remote`, have exactly four sources: Cowork, Claude Tag, Claude Duet, and the new projects experience. Claude Code cloud sessions, including Claude Code cloud scheduled tasks, run on cloud infrastructure but are not remote sessions, and the session endpoints do not return them. The exception is a Claude Code cloud session that belongs to a project in the new projects experience.